**A new connection's first 10 seconds**

A connection in Claude Platform OAuth linked billing (beta) ties a customer's Claude organization to one of your user profiles, and a new one usually works immediately. It can, however, take about 10 seconds after the code exchange. During that time the status may read `connected` while the Claude API still returns 403 `user_profile_billing_not_authorized`. Let about 10 seconds pass, counted from the exchange, and send the request one more time.